Leaking data through a crafted link is harder on Claude Managed Agents (beta) because the fetch tool refuses addresses that never appeared in the session. The protection is partial. A relayed customer message, a search result, a fetched page or a custom tool's result may each introduce a URL, and `bash` can send requests that no web-tool domain list controls. A comparable rule exists on the Messages API, with other accepted sources. To cover the gaps, limit the environment's networking and keep `allowed_domains` configured on `web_fetch`.